Nadia, a marketing analyst, finds that most of her new Claude Code plugin works while the part that relies on its included server does nothing. She suspects a broken install until she spots this line:

```text
Bundled MCP server "<name>" was not started: it needs configuration
```

The plugin includes the server as an MCPB bundle that declares `user_config`, the settings a user supplies. Either a required setting has no saved value yet, or a saved value fails the bundle's own validation. Claude Code therefore skips starting that server, and the rest of the plugin works.

For a plugin from a marketplace, she supplies the values through **Configure** on the `/plugin` **Installed** tab. Before v2.1.285, Claude Code skipped the server without showing this line.